**An empty `thinking` block still has a cost**

An empty `thinking` block in a Claude Opus 5.6 response means that the text was withheld, not that thinking was free. The tokens spent on thinking are billed as output tokens and count toward the request's `max_tokens` limit whether or not their text is returned. To spend fewer of them in a Messages API call, choose a lower effort level, the setting that governs how much the model thinks:

```python
output_config={"effort": "low"},
```